**Gateway token renewal for launcher-started Code sessions on macOS**

Token renewal lets Claude Code fetch a new gateway token on its own in Claude Desktop on 3P on macOS, when a corporate launcher (the program through which an organization starts Claude Code) set the original token. It has two preconditions: Claude Desktop must be version 18.35363.0 or later, and the gateway's address must use HTTPS. Where renewal isn't set up, an expired launcher token makes replies in the Code session fail, and they keep failing until the user selects **Try again**.